# Questions and Answers: How Claude Agents Chain Tools

These answers draw on examples in Claude Academy's course on Claude with Google Cloud's Vertex AI. An agent is Claude working toward a goal with a set of tools that it decides how to combine.

**Which tools does the example datetime agent have?**
It has three. `set_reminder` creates a reminder for a specific time, `add_duration_to_datetime` adds time to a given date, and `get_current_datetime` returns the current date and time.

**Does Claude call every tool for every request?**
No. In the datetime example, the chain matches the request. A reminder for March 21, 2030 at 8AM takes only `set_reminder`, and "What's the time?" takes only `get_current_datetime`.

**When are several calls needed?**
"What day of the week is it in 11 days?" takes `get_current_datetime` followed by `add_duration_to_datetime`. "Set a reminder to go to the gym next Wednesday" requires all three tools in sequence, ending with `set_reminder`.

**Which tools does Claude Code combine?**
The course lists generic ones. For locating things, there are `glob` (find files), `grep` (search file contents) and `LS` (list files). For working with files, there are `read` (read a file), `write` (create a file) and `edit` (edit a file). In addition, `bash` runs commands and `webfetch` fetches a URL.

**What does a chain look like in Claude Code?**
Installing dependencies is one. Claude Code reads project files to understand the configuration, and afterward it runs the appropriate installation commands through `bash`.